**Reading the `Union` and `Of...` names in Anthropic's Go SDK**

*Every Managed Agents sample is full of `SomethingUnion{OfSomething: ...}` and `anthropic.Bool(true)`. Is there a pattern, or do I memorize each one?*

There is a pattern. When a Claude Managed Agents parameter can take several forms, the Go SDK models it as a struct whose name ends in `Union`. You pick the form by setting the matching `Of...` field: `OfCloud` for a cloud environment config, `OfLimited` for limited networking, `OfString` for an agent named by its ID. Values are wrapped with helpers such as `anthropic.String(...)` and `anthropic.Bool(...)`.

```go
anthropic.BetaSessionNewParamsAgentUnion{OfString: anthropic.String(agent.ID)}

anthropic.BetaCloudConfigParamsNetworkingUnion{
    OfLimited: &anthropic.BetaLimitedNetworkParams{
        AllowPackageManagers: anthropic.Bool(true),
    },
}
```

The pattern helps you read code. For the exact variant names of an unfamiliar union, check the Go SDK repository.